**All I have is an endpoint, `https://api.githubcopilot.com/mcp/`. How does that become something a Managed Agent can be configured with in Java?**

Wrap it in `BetaManagedAgentsUrlMcpServerParams`, the Anthropic Java SDK class that describes an MCP server reachable by URL. Give it a name along with the address, and pass the result to `.addMcpServer(...)` while creating the agent through the beta Managed Agents API:

```java
import com.anthropic.models.beta.agents.BetaManagedAgentsUrlMcpServerParams;

var githubServer = BetaManagedAgentsUrlMcpServerParams.builder()
    .name("github")
    .url("https://api.githubcopilot.com/mcp/")
    .build();

// on AgentCreateParams.builder():
.addMcpServer(githubServer)
```

That endpoint is GitHub's MCP server. The object carries no authentication. Credentials for the URL belong in a vault, the credential store that a session attaches at creation time.